Whether an scvi-tools installation needs upgrading from the deprecated 0.x API can be settled by looking for one attribute on the `SCVI` model class. If `setup_anndata` is missing from `scvi.model.SCVI`, the old API is active and an upgrade is due; if it is there, the 1.x API is in use. Anthropic's Bio-Research plugin writes this check in `environment_setup.md` as `hasattr(scvi.model.SCVI, 'setup_anndata')`.